**Voice STT languages in Claude Code 2.1.69**

Voice STT, the speech-to-text support behind voice input in Claude Code, was extended to 10 new languages in version 2.1.69, which brought the total to 20. The languages added in that release of Anthropic's coding tool were Russian, Polish, Turkish, Dutch, Ukrainian, Greek, Czech, Danish, Swedish and Norwegian.